Natural ambient sound is something Seedance 2.0 generates without being asked, and spelling out the sounds to keep makes the audio feel scripted. For that reason, removing the layered music bed and burned subtitles from a generated video should take only two prompt lines, `No music score.` and `No subtitles or on-screen text.`, with no list of background noises after them. This guidance belongs to the `quickdesign` skill, which teaches Claude to generate media through QuickDesign's CLI.